**How to look up your Claude API tier, limits and monthly cap**

The Claude API assigns limits by usage tier, a level on which Anthropic places each organization automatically according to its usage history and account standing. Two pages in the Claude Console show where an organization stands.

1. Open the Rate limits page at `platform.claude.com/spending/rate-limits`. It displays your organization's tier and its current limits.
2. Open the Spend limits page at `platform.claude.com/spending/spend-limits`. It displays the monthly spend cap, and it is also where you set a spend limit of your own.
3. Compare the tier with its cap. The spend cap is the most that an organization can spend on the API in one calendar month.

| Usage tier | Cap per calendar month |
| --- | --- |
| Start | $500 USD |
| Build | $1,000 USD |
| Scale | $200,000 USD |
| Custom | None; limits are arranged with the account team |

The label from step 1 needs care on two platforms. On Claude Platform on AWS and on Claude Models on Google Cloud (Anthropic managed), the Rate limits page reads **Custom tier** for every organization, whichever usage tier it really holds. The Start, Build and Scale caps still apply there, so the label does not mean that spending is uncapped. Some details also work differently on those two platforms, including how spend is counted and how the cap is raised.

A tier is not permanent. Organizations can advance to a higher one over time as they use the API.